A computer science student named Tomás has a tunnel running and a fresh public address on his screen, but he is unsure what to tell his app about where Zoom should send people after they approve it. The Hello World Zoom App quick start in the Zoom plugin for Claude answers this with one `.env` variable, `ZOOM_APP_REDIRECT_URI`. Its value is the ngrok https URL with `/auth` added, and it is set before the server is started with `npm run dev`:

```ini
ZOOM_APP_REDIRECT_URI=https://abc123.ngrok.io/auth
```

Here `abc123.ngrok.io` is only a placeholder; Tomás substitutes the address that ngrok gave him. The `/auth` ending matches the Express route in `server.js` that handles the OAuth callback and exchanges the authorization code for tokens. The server passes the same variable as `redirect_uri` both in the `/install` redirect and in the token request.